`toolChoice` is an optional parameter of `sampling/createMessage`, the Model Context Protocol (MCP) request in which a server asks the client to sample an LLM. It has the type `ToolChoice`, controls how the model uses tools, and defaults to `{ mode: "auto" }`. The client MUST return an error if `toolChoice` is provided but `ClientCapabilities.sampling.tools` is not declared. Sampling is deprecated as of protocol version 2026-07-28 (SEP-2577).

```json
"toolChoice": { "mode": "auto" }
```